An agent on the Claude Messages API needs to lose access to one tool, but Claude's latest turn stopped at a server tool result. A textual system instruction is accepted at that point; a change to the tool set is not. The application has to resume the turn, and then deliver the change in the following `system` message. The blocks affected are `tool_removal` and its counterpart `tool_addition`, from the beta mid-conversation tool changes feature on select models, and neither can directly follow a paused `assistant` turn.